A tooling engineer maintains a Claude Code plugin that tracks what a group of agents is doing. She has been matching agents from one hook event to the next with her own lookup table, and her status display cannot tell an agent with nothing to do from one that is waiting.

Claude Code 2.1.289, released on October 3, 2026, added three things for plugin authors in her position:

- `agent.spawn` for teammates
- one agent id across plugin hook events
- idle and waiting states in `$.agent.list()`

With a single agent id shared by the plugin hook events, she can match events to an agent by that id. For the status display, she calls `$.agent.list()` and reads the idle and waiting states that it reports. These additions need version 2.1.289 or later, which she and her plugin's users can check with `claude --version`.